**Q: Is saving the IDs of finished tool calls enough for deduplication? Claude Managed Agents client, async tools enabled, and one tool books meeting rooms.**

Saving only finished calls is too late. More than one idle event can list the same call, including a call you have already started, and a list of finished calls wouldn't recognize it. Keep two records:

1. The call's event ID, written before you start the tool.
2. The call's result, written before you send it.

The first stops a second booking while the first is in progress. The second means you still have the result if the client dies between running the tool and sending the reply. Put both in storage that outlives the client, because an in-memory set disappears on restart.